Before taking self-hosted Claude Managed Agents back to release 0.16.x or earlier, check where your sandboxes run. On Google Kubernetes Engine, the cluster's version decides whether you should proceed, and restoring a backup in place of redeploying does not lift the restriction. Go ahead only when the cluster remains on GKE 1.35.